Under adaptive thinking, `thinking` blocks are not guaranteed in every response of a Claude API tool loop. A model such as `claude-opus-5-6` can leave the block out when the step ahead is obvious. Placement is predictable, though: whenever the block is present, it is the first item in the response. Python code that checks each block's type copes with both cases:

```python
for block in response.content:
    match block.type:
        case "thinking" if block.thinking:
            print(f"[thinking] {block.thinking}")
        case "text":
            print(f"[text] {block.text}")
```